A help desk routes tickets into eight queues using the large Claude model that the team picked for its first prototype. The developer suspects that the job is too simple for it and plans to swap in a smaller one on Friday afternoon.

A model larger than the task needs is a recognized source of latency on the Claude API. The way to address it is to sweep model choice and effort together on the project's eval: run combinations of the two settings over the same tickets and compare time and routing quality.

The sweep matters because a faster model isn't automatically a faster task. What counts is time per completed ticket, measured beside the current setup in the same run. The Friday plan also underestimates the work, since moving to another model is a migration and should be planned as one.